**How to handle a system that a commerce agent cannot use**

A deployment of the reference agents in anthropics/commerce-agents will sometimes lack a system that the backend interface covers. The right handling depends on why it is missing.

**1. The system is not wired yet.** Implement the backend method so that it fails. Merchant methods raise `ChangeNotApplicable`, defined in `merchant_agent/changes.py`. Leave the tool registered, which keeps the prompt bytes unchanged. Every call passes through the role's executor (`ShoppingToolExecutor` or `MerchantToolExecutor`, both over `BaseToolExecutor` in `commerce_common/execution.py`), and its `execute` method never raises, whether the caller is the Messages API runtime, the Agent SDK toolset or the MCP server.

**2. The business does not have the system at all.** Make it absent by turning off its `enable_*` switch on the role's config. The system's tools (`absent_tools()`) and prompt lines are removed on all three paths, and the executor refuses those tool names. Park the skills that need the system under `skills/_staged/`. From then on the prompt bytes are fixed for that deployment.

**3. The system is on, but one item or seller is not served.** Use `NotOffered` from `shopping_agent/backend.py`, which is the narrower signal for this case.

**4. The deployment wants its own error mapping or result wording.** Subclass the role's executor to supply a `domain_error` mapping or different wording, and pass the subclass as `executor_class=`. The argument is accepted by `ShoppingAgent` and `MerchantAgent`, by the SDK toolsets, and by the `build_server` function of the MCP servers.